**Decision Guide: Preparing for the product-legal Cold-Start Interview**

These questions help a user of the product-legal plugin, from Anthropic's claude-for-legal repository, plan for its cold-start interview, the setup conversation that produces the plugin's configuration.

**Which setup fits the time available?** The quick setup takes 2 minutes. It records the user's role, whether the review framework is a formal gate or advisory, and whether the product/practice context is consumer, enterprise or both, with sensible defaults for the rest. The full setup takes 15 minutes and adds the escalation matrix, review framework categories, house memo format, launch tracker integration and the risk calibration table, which shows what blocks versus what ships.

**Why give detailed answers?** According to the cold-start-interview skill, every command reads the configuration the interview creates, so generic settings lead to generic results. Stating what counts at the company as a P0 blocker and what is just an FYI is what lets the plugin know the house framework. Greater specificity makes the outputs fit the company more closely.

**What is worth having at hand?** Claude is told to assume that a company description, playbook, escalation matrix, style guide, handbook, jurisdiction list or matter portfolio likely exists already. Its default request for anything beyond a sentence is "Paste a link or a doc, or give me the short version," so links and documents replace retyping.

**What if the interview is interrupted?** The words "pause," "stop" or "let me come back to this" save progress. Claude writes a partial file to `~/.claude/plugins/config/claude-for-legal/product-legal/CLAUDE.md`, headed by `<!-- SETUP PAUSED AT: [section name] — run /product-legal:cold-start-interview to resume -->`, with `[PENDING]` rather than `[PLACEHOLDER]` on open fields. Rerunning the command brings a choice to resume or start over, and earlier answers are not asked for again.